**How much each skill or connector was used on a day**

Questions about how much a particular skill or connector was used on one day are answered by two GET calls in the beta organization Analytics API of the Claude platform. Results from either call are paged with a cursor. Skill-by-skill figures come from the `/skills` path, named Get Skill Usage, and connector-by-connector figures come from the `/connectors` path, named Get Connector Usage.

```
GET /v1/organizations/analytics/skills
GET /v1/organizations/analytics/connectors
```